A principal investigator's draft protocol says what counts as a side effect but not how long the team keeps watching a participant once one appears. Section 8.3.4 of the clinical trial protocol template in Anthropic's anthropics/healthcare repository, titled Time Period and Frequency for Event Assessment and Follow-Up, lists what belongs there. The template is an asset of the clinical-trial-protocol skill.

Writers are asked to describe how adverse events (AEs) and serious adverse events (SAEs) will be identified and followed until resolved or considered stable. They specify procedures for recording and follow-up, including the assessment tools used to monitor AEs, and these must be consistent with Section 8.2, Safety and Other Assessments. They also state the duration of follow-up after events appear, with 1 week and 2 months given as examples. The investigator adds each item and checks it against the draft's Section 8.2.